A crossword-clue workshop is being built in Ruby on Claude Fable 5.2 (`claude-fable-5-2`). In testing, one request is declined and the solver sees an empty panel, although the developer assumed another model would step in.

Nothing steps in unless the request asks for it. Refusal fallbacks on the Claude API are opt-in, and a refused request with none configured simply stops. New Claude Fable 5.2 code should include the server-side `fallbacks` parameter by default. It is a beta feature, sent on the beta messages call with the header `server-side-fallback-2026-07-01`:

```ruby
response = client.beta.messages.create(
  model: :"claude-fable-5-2",
  max_tokens: 16000,
  fallbacks: [{model: "claude-opus-4-8"}],
  messages: [{ role: "user", content: clue_request }],
  betas: ["server-side-fallback-2026-07-01"]
)
```

Here Claude Opus 4.8 is the fallback model. This form needs a provider with server-side support. On other providers, leave `fallbacks` out and let the Ruby SDK retry through `Anthropic::BetaRefusalFallbackMiddleware`.